**How do I look up one specific workspace in my Anthropic organization through the API?**

Use the Get Workspace endpoint of the Claude API. It is a `GET` request to `/v1/organizations/workspaces/{workspace_id}`, and it retrieves the one Workspace in your organization whose ID you put at the end of the path.

```
GET /v1/organizations/workspaces/{workspace_id}
```

On the direct Claude API, the full URL is `https://api.anthropic.com/v1/organizations/workspaces/` followed by the ID. A successful call responds with status 200 and a `Workspace` object describing that single Workspace, including values such as its `name`, `created_at` timestamp and `tags`.